A job description generator is a Claude project built for drafting role postings. Projects in the Claude apps each have a knowledge base, a set of uploaded documents that Claude references in all chats within that project. For this use, the knowledge base gathers past job descriptions, team charters and internal headcount request documents. Working in the project, a person drafts job descriptions with Claude that reflect the team's actual work and culture.